Dana runs engineering at a logistics startup. Her developers work in Claude all day, and her two security analysts track vulnerabilities in Mend.io. She wants both groups to see the same security information without leaving the assistant they already use.

Mend AppSec MCP, listed in the Claude marketplace, is built for that split. It brings Mend.io application security (AppSec) intelligence directly into Claude, and its listing names two audiences. Developers get help securing software as they build it. Security teams get help understanding risk across the organization and acting on it.

Dana finds the listing on the Claude marketplace page for Mend AppSec MCP and uses its "Add to Claude" link. The listing describes the aim as securing code as it's created, resolving risk faster, and making better AppSec decisions.